**Q: New admin, sorry for the basic question. What are artifact "templates" in Claude, where do I enable them, and will I break people's work if I disable one later?**

A template is the starting point a user chooses when creating an artifact, such as Slides, Docs or Design. On Claude Team and Enterprise plans, you decide which ones are offered: open Organization settings > Artifacts, find Templates, and turn on each one you want users to have.

Disabling a template later is safe for existing work, because artifacts already made from it are not affected. Don't confuse that with the main Artifacts setting. Turning that off blocks everyone from opening, editing, downloading or sharing the organization's artifacts (legacy and live artifacts keep working) until it is back on.